**Q: Why would the first cached call to Claude Opus 5.6 cost more for input than an uncached call?**

Storing a prefix in the prompt cache is billed as a cache write, and writes are priced above base input tokens. A write with the 5-minute lifetime costs 1.25 times the base input price, and a write with the 1-hour lifetime costs 2 times.

Claude Opus 5.6 prices per million tokens (MTok):

| Token type | Price |
| --- | --- |
| Base input | $4 |
| 5-minute cache write | $5 |
| 1-hour cache write | $8 |
| Cache hit | $0.20 |
| Output | $20 |

The saving arrives on later requests, when the same prefix is read from cache at $0.20/MTok on Claude Opus 5.6 in place of the $4/MTok base rate.